`/comp-analysis`, a skill in the HR plugin from Anthropic's anthropics/knowledge-work-plugins repository, gives the tip "Total comp, not just base". It advises users to look beyond base salary, which is the cash component, and to include equity, bonus and benefits in the analysis. The stated aim of adding those components is a complete picture of compensation.